**Q: How much of Aura Intelligence's data still ends up without a category now that it uses Claude? And why would anyone outside the data team care about that number?**

Anthropic's case study on Aura Intelligence reports that Claude in Amazon Bedrock lowered the company's unclassified data rates to under 8% across industries. The unclassified rate is the share of data left without a classification. The case study calls it a crucial metric for customers who make significant financial decisions based on Aura's insights, and Aura's customers include private equity firms, hedge funds and management consulting firms. It links the lower rate to Claude's accuracy, which it reports as 94% overall and 100% in the tech, finance and medical sectors.